Keeping region and workspace out of application code is possible on Claude Platform on AWS, provided the process environment supplies both. A Ruby program can then call `Anthropic::AWSClient.new` with no arguments instead of `Anthropic::AWSClient.new(aws_region: "...", workspace_id: "...")`. Each value is mandatory and has no fallback, so construction throws if either is absent from both the arguments and the environment. The region is read from `AWS_REGION`, and the Claude workspace that receives the requests is identified by `ANTHROPIC_AWS_WORKSPACE_ID`.